On Kubernetes, finding out why a Claude Enterprise MCP tunnel client won't connect means testing from inside a pod of the Helm install. Choose one that hasn't become Ready. When that pod shows something other than `Running`, handle it as a stalled rollout instead. Otherwise, open its `tunnel-client` container and call `doctor` with the config file's path, using your own install name if it isn't `mcp-tunnel`:

```bash
kubectl -n mcp-tunnel exec <pod> -c tunnel-client -- \
  /tunnel-client doctor --config /etc/tunnel-client/config/tunnel-client-config.yaml
```